**I'm new to this. If I want Claude to answer from my documents using RAG, what are the stages from start to finish?**

A complete retrieval-augmented generation (RAG) pipeline, as taught in Claude Academy's course on Claude with Google Cloud's Vertex AI, has six steps:

1. Chunk the source text into manageable pieces.
2. Generate embeddings, which are numerical representations of each chunk.
3. Store them in a vector database, which is optimized for storing, comparing and searching long lists of numbers.
4. Embed the user's query with the same embedding model.
5. Find the stored embedding most similar to the query embedding.
6. Build the final prompt, giving Claude the question and the most relevant chunk.

The first three steps are preprocessing done ahead of time, and the last three run when a user submits a query.